A data engineer has to plan disk space and time before loading filings for his team. In the Archil EDGAR demo from anthropics/claude-quickstarts, `seed.py` uses one sandbox with an exclusive mount to load three quarterly SEC series and EDGAR's two bulk indexes. `submissions.zip` is every company's complete filing history, about a million JSON files and 5 GB. `companyfacts.zip` is every XBRL financial fact, 20k files and 18 GB.

The full load is about 70 GB on the disk and takes an hour or two. Setting `EDGAR_FROM=2021q1` cuts the quarterly series to five years, and re-runs only fetch missing quarters.

Before running `python seed.py`, he must set `SEC_USER_AGENT` in `.env`, because the SEC requires a `User-Agent` naming the downloader on every download.